**Q: What can I read about an agent's `grep` and `read` tools from Terraform?**

Two things for each tool. The `anthropic_beta_agent` data source in the Anthropic Terraform provider, which is in public beta, retrieves a Claude Managed Agents agent by its `agent_id`. Its per-tool settings sit under `tools.agent_toolset_20260401.configs`, and the `grep` and `read` entries there share the same shape:

- `enabled` (Boolean)
- `permission_policy` (Attributes), the permission policy for tool execution

The full paths are `tools.agent_toolset_20260401.configs.grep` and `tools.agent_toolset_20260401.configs.read`. Both attributes are read-only, so the data source reports them and you don't set them there. Note that `tools` and `configs` are each attribute lists, which matters when you write expressions against them.